**Q: Do I need separate cache logic depending on whether the advice comes back as `text` or `encrypted_content`?**

One code path is enough. With the Claude API's advisor tool (beta), the executor model's prompt always holds the plaintext advice, whichever variant your client received, so caching behaves identically for both. The `advisor_tool_result` block caches like any other content block: place a `cache_control` breakpoint after it in a later request and it hits.

That describes executor-side caching, which is one of two independent layers. The other, advisor-side caching, covers the advisor model's own transcript and is switched on separately through `caching` on the tool definition.